The Raw Data Pattern page in the Zoom plugin's Electron Meeting SDK examples names three risks of raw data flows. Performance overhead arises if frame handling is not bounded. Sensitive data can be exposed if raw buffers are not protected. Native addon dependencies carry version mismatch risks. The page is part of the partner-built Zoom plugin for Claude, kept in the anthropics/knowledge-work-plugins repository on GitHub.